# Decision guide: what to put in an MCP server's `resources` capability

Any Model Context Protocol (MCP) server that exposes resources, meaning data such as files that clients can use as model context, MUST declare the `resources` capability under the 2026-07-28 specification. The choice left to the server author is which of two optional features to advertise.

**Will the server send notifications when the list of available resources changes?** If so, advertise `listChanged`.

**Will the server send update notifications about specific resources?** If so, advertise `subscribe`. This feature covers resources that a client requests through `subscriptions/listen` using the `resourceSubscriptions` filter.

The two answers are independent, which gives four valid outcomes:

| List notifications | Per-resource updates | Advertise |
|---|---|---|
| Yes | Yes | `listChanged` and `subscribe` |
| Yes | No | `listChanged` alone |
| No | Yes | `subscribe` alone |
| No | No | neither |

A server with both features declares:

```json
{
  "capabilities": {
    "resources": {
      "listChanged": true,
      "subscribe": true
    }
  }
}
```

A server with neither may omit both fields, leaving an empty object:

```json
{
  "capabilities": {
    "resources": {}
  }
}
```

Whichever row applies, the declaration carries an obligation. Once `resources` is declared, the server MUST answer `resources/list` requests with the set of resources currently available to the requesting client. An empty set is a permitted answer, so a server with nothing to offer at the moment still responds. The set MAY also change over time. It MUST NOT vary per-connection, and it MUST NOT vary as a side effect of other requests made on the connection.